Spellbook's contract tools, built on Claude, shorten the work on an agreement from roughly 10 hours of lawyer time to about one. Anthropic's case study of Spellbook also describes where the recovered hours go. It says they let lawyers concentrate on the reasons they got into law in the first place, which it names as judgment, negotiation, and strategy.